**How broad or narrow can I make one KMS key's reach across workspaces on Claude Platform on AWS? Just want the menu of choices.**

With a customer-managed encryption key (CMEK), the key policy's conditions set the reach, and there are three levels:

1. **All workspaces in the AWS account:** remove the `StringEquals` entry and retain `ArnLike`.
2. **Listed workspaces, for encryption and decryption:** put each compartment ID in the `StringEquals` entry. Anthropic's sample policy is written this way.
3. **Listed workspaces, for every call including `kms:DescribeKey`:** in both service principal statements, make `aws:SourceArn` a JSON array of full workspace ARNs. `StringEquals` becomes optional.

Whichever list you use, it has to contain every workspace that the key is already attached to.